If judge explanations or confidence intervals are missing from a hillclimb eval report on Claude Platform, the place to check is the state that the adapter handed over. Such content is optional, and so are reps, splits and attachments. Leaving it out does not break the report; the corresponding parts are hidden. This show-what-is-present, hide-what-is-absent rule is how the hillclimb renderer treats `state.json` when it produces `report.html`, so getting those items displayed means including them in that file.